Reusing one request body for live calls, batches and token counts breaks once it asks for server-side retries. Batch processing and token counting on the Claude API both turn the field away, and counts are made per model ID instead. Reusing a client has a similar catch: one configured for client-side fallback triggers an SDK error, and a client without middleware is required. The field in question is `fallbacks`, from the server-side fallback beta.